**Vault credentials and a Managed Agents database restore**

A vault credential can be used by an agent very soon after a database restore on a self-hosted Claude Managed Agents server. Unfinished turns can restart as soon as the servers start, and their model calls and MCP calls restart with them. If an agent must not use a given vault credential even for a few minutes, revoke it at the service that issued it, and do so before you restore the backup.